**What an AWS STS identity token says, and how the Claude API reads it**

An AWS workload can reach the Claude API through Workload Identity Federation (WIF), in which it exchanges an OIDC identity token signed by AWS. The recommended way to obtain that token is the AWS STS `GetWebIdentityToken` API. The call returns a token asserting the IAM identity of whoever made the call. It runs on the workload's ambient AWS credentials, meaning the credentials already present where the code runs, so a single integration serves Lambda, EC2, ECS, and EKS.

On the Anthropic side, a federation rule decides which tokens map to which Anthropic service account. Three parts of the token are available to that rule.

The first is the audience. This is the value the workload passes to `GetWebIdentityToken`, and for the Claude API it is `https://api.anthropic.com`. The rule matches the same value.

The second is the `sub` claim, which holds the ARN of the calling IAM role in this form:

```
arn:aws:iam::<account>:role/<role-name>
```

A function running as `inference-worker` in account `123456789012` therefore presents `arn:aws:iam::123456789012:role/inference-worker` as its subject.

The third is a claim whose name is itself a URL, `https://sts.amazonaws.com/`. It contains `aws_account`, `org_id`, and `principal_id`, along with any `request_tags` that the caller passed when requesting the token.

Audience and role ARN form the basic match. When those two are too coarse, the rule can also test the values inside the `https://sts.amazonaws.com/` claim with a `condition` written in Common Expression Language (CEL).